Ahead of Friday's meeting, Beatriz likes to give each board member a heads-up. Her usual method is to copy a few slides into three messages, and the results read alike.

Having built her board deck, Claude Cowork already knows the quarter's full context, so it can draft a targeted pre-brief for each person. Beatriz asks it for a Slack message per board member based on what that person will care about most, and spells out who gets what. In Claude Academy's example, the CFO gets the revenue reconciliation and Apex partnership economics, the product lead gets the consolidation impact and engineering velocity, and the customer advocate gets the churn story and NPS data. The example prompt closes with: "Personalize each one — don't just cut the same deck three ways."